**How can I tell whether the server is doing auto mode's checks in my current Claude Code session?**

While the session is in auto mode, run this at the Claude Code prompt:

```text
/status
```

Look for the **Auto mode server** row. `Enabled` means the server's checks are deciding the session's actions, such as whether a shell command or network request may run. `Disabled` means the session has fallen back and the server's checks no longer decide. The row is a quick thing to look at after you see the auto mode notice saying the session isn't eligible, or when you start a new session after a gateway change.